Getting a Claude Platform docs sample to run on your Developer API key takes up to three steps. Set `ANTHROPIC_API_KEY` first. Next, check the key's scope, since an organization-scoped key requires each Claude API sample to name a workspace. SDK, CLI and `x-api-key` cURL samples are ready at that point. The third step applies only to cURL samples that use CLI sign-in, where

```
Authorization: Bearer $(ant auth print-credentials --access-token)
```

becomes

```
Authorization: Bearer $ANTHROPIC_API_KEY
```